**Skill scanning and skills not saved in the app**

Skill scanning in Claude Desktop on third-party (3P) doesn't cover skills that aren't saved in the app at all. One example is Claude Code skills kept in `.claude/skills` folders on the device. This matters because a Code session in Claude Desktop loads those skills too, so a session can use a skill that the scan has never checked.